**Which agents actually run when I use Anthropic's Code Review Plugin, and what does each one do?**

There are four kinds. Two CLAUDE.md compliance agents check the pull request against the repository's guideline files, and there are two of them for redundancy. One bug detector looks for obvious bugs, and only in the changes themselves. One history analyzer draws context from git blame and history. Those four reviewers run in parallel. The last kind is the confidence scorer: the plugin uses one per issue, so that each issue is scored independently. The README writes their number as "Nx", since it follows the count of issues.